# Design note: rolling out Claude Desktop settings to a mixed-version fleet

One managed configuration often reaches Claude Desktop devices on several releases. Three settings show three ways an older release can diverge, and each calls for different rollout timing.

**A restriction that older devices ignore.** Claude Desktop v2.26454.0 (2026-10-06) gave `claudeAiImport` the value `allowedOrganizationUuids`, a list of Claude.ai organization IDs that limits history imports to sign-ins to those organizations. Earlier releases disregard the list and go on permitting every import they permitted before. The limit holds only on devices running v2.26454.0 or later.

**A value that older devices reject.** Claude Desktop v2.9939.2 (2026-09-24) widened the `resource` field of the sign-in objects `inferenceIdpOidc` and `inferenceGatewayOidc`. Besides a web address, it accepted an identifier with its own scheme, such as an AD FS relying-party identifier (`urn:…`), passed to the identity provider exactly as written. A value without a scheme is still sent as `https://<value>`. An earlier release that meets such an identifier ignores the entire sign-in object, not merely `resource`. This value must wait until every device has updated.

**A default that differs by release.** The same v2.9939.2 release stopped defaulting `autoModeEnabled` to `false`. With the key unset, updated devices offer Auto mode in the Code tab and start new Code tab sessions in it where the model supports it. Devices that have not updated read unset as `false` and keep Auto mode off. An explicit `false` removes Auto mode from both the Code and Cowork tabs. An explicit `true` adds it to Cowork as well, where sessions still begin by asking before each action unless the user last picked "Automatically approve".